The time between a patch's publication and the arrival of an exploit is getting shorter, according to Anthropic. Its explanation is that AI models excel at the mechanical analysis of turning a patch back into a working exploit, and that they are very effective at spotting the signatures of known, already-patched vulnerabilities on systems that have not been updated. For this reason, Anthropic's post "Preparing your security program for AI-accelerated offense" puts one recommendation first: "Close your patch gap."